**Q: I follow Claude Code from my phone with Remote Control. Do I still have to wait for the whole reply before anything shows up?**

From Claude Code 2.1.326, no. Remote Control replies now stream to your phone or browser as they are written, and this applies to sessions started with `claude remote-control`, Claude Desktop sessions and VS Code sessions. The same release improved how secrets are masked in the push notifications that come from Remote Control and from cloud sessions.